A freelance IT consultant had just taken on a dental practice whose Microsoft environment came with a long list of open recommendations in Griffin31. She wanted help from Claude with the whole arc of the job: deciding what to tackle first, laying out the fixes, making them, and keeping a record of what had been done.

The Griffin31 plugin, listed in the Claude marketplace, is described as covering exactly that sequence. Its listing says it lets you "Work a Griffin31 account: pick where to start, plan what to fix, remediate it in the Microsoft portals, and track the work in Griffin31 cases." The changes themselves happen in the Microsoft portals, while the tracking lives in Griffin31 cases. To get it, she would open the plugin's marketplace page at claude.com/marketplace/plugins/griffin31 and use the "Add to Claude" button there.